After a monthly report finishes, a finance analyst has questions about it. How much data did it read, how much was billed, did it come from cache, and where did the effort go?

The answers sit in `statistics.query` on the finished BigQuery query job. The bigquery-api skill in claude-tag-plugins lists six items there:

- `totalBytesProcessed`
- `totalBytesBilled`
- `cacheHit`
- `totalSlotMs`
- `numDmlAffectedRows`
- `queryPlan`, a breakdown by stage

He gets the `statistics` object by calling `jobs.get`, which is `GET /projects/{p}/jobs/{jobId}` with a `location` parameter. Processed and billed bytes are separate fields, so he can read each on its own. `cacheHit` covers his cache question, and `queryPlan` shows the query stage by stage. These fields are documented for a query job that has finished.